A publishing group has two Anthropic organizations, one for its magazine tools and one for its textbook tools. A developer with logins to both has prepared an S3 bucket for the textbook workspaces, but happens to be signed in on the magazine side.

He needs to switch before connecting. For Enterprise Frontier Safeguards customer-owned storage, the beta feature that keeps Sealed Safety Data in your own Amazon S3 bucket, you sign in to the Claude Console in the Anthropic organization whose workspaces will use the bucket. The reason is that the IAM roles giving Anthropic access accept only that organization's ID.

So he signs in to the textbook organization, where an Organization Admin connects the bucket. From the Data retention page he selects **Organization**, then clicks **Connect storage** under **Storage destinations**, or **Finish setup** if the dialog was begun earlier.